Claude Haiku 5.5 run at `low` effort is a suitable setup for classifying support tickets in high volume through the Claude API. No current Claude model is faster or more cost-effective, and the `low` effort level is enough for simple requests such as classification. In the Anthropic Python SDK, the model ID goes in `model` and the effort level goes in `output_config`:

```python
message = client.messages.create(
    model="claude-haiku-5-5",
    max_tokens=2048,
    output_config={"effort": "low"},
    messages=[{"role": "user", "content": classification_prompt}],
)
```

Here `client` is an `anthropic.Anthropic()` instance and `classification_prompt` holds the instructions plus the ticket text.